Keeping a headless Zoom meeting bot thread-safe on Linux means guarding shared state with mutexes, moving data through thread-safe queues, and keeping callback code free of heavy work. One call in particular does not belong inside a callback: `CleanUPSDK()`. The reason for all four precautions is that the Zoom Meeting SDK for Linux runs its callbacks on the SDK's own threads. The advice appears in the `meeting-sdk/linux` skill of the Zoom plugin.